Will editing a request break its signature? A developer of a warehouse inventory assistant asks this before adding a header to Claude calls that go through a cloud platform from the Anthropic PHP SDK. She is considering re-signing the request herself.

She doesn't need to. Middleware, the SDK's hook around each HTTP request, forms a chain in which `$next` passes the request along. Inside the innermost `$next`, the SDK refreshes access tokens and signs or authorizes requests to cloud platforms. A change made in middleware therefore happens before the signing:

```php
public function handle(RequestInterface $request, \Closure $next): ResponseInterface
{
    return $next($request->withHeader('x-warehouse', 'north'));
}
```

If the middleware calls `$next` more than once, for example in a custom retry, the request is signed again on each call.